**Q: I've always felt that writing the fix is the easy part and figuring out the cause is what eats my day. Does Anthropic's piece on debugging with Claude see it the same way?**

Yes. Anthropic published "Fix software bugs faster with Claude" on October 28, 2025, and the article argues that the hardest part of debugging usually isn't fixing the bug but "understanding why your code broke in the first place." It gives examples: an error message that points to a symptom rather than the cause, or unexpected behavior that traces back to code from three sprints ago. The article covers using Claude.ai, the web interface, and Claude Code, the command line tool, to analyze errors, trace root causes and implement fixes faster.